Prompt cache invalidation can contaminate a cost comparison between Claude effort levels. When a measured conversation switches its top-level effort partway through on the Messages API, some or all of the cache may be invalidated, and the resulting noise gets counted as part of that effort level's cost. To keep the comparison clean, a developer uses one fixed effort for each session being costed.